An interview about your stack, a playback of the resulting plan, and then a scaffold built on the blueprint's reference packages: this is how a new agent begins with the Claude Code plugin for Claude for commerce, an open-source reference implementation for commerce agents on Claude. A travel company could ask for just the customer-facing shopping agent, just the operator-facing merchant agent, or the pair. The command that does this is:

```
/scaffold-commerce-agent
```